**Breaks and the monthly close at Morgan Stanley**

Each month Morgan Stanley closes its books, and some records held in different systems turn out not to match. Finance calls these differences "breaks." The finance staff who look into them are known as controllers, and their task during the close is to trace information across multiple systems until they find out why the records disagree.

Morgan Stanley worked with Anthropic to build an AI agent that helps with this investigation. Development took under five months, and the agent uses Claude Sonnet 4.6. Anthropic described the project in an article dated December 18, 2026, by which time the agent was in production.

The agent's role is defined in relation to the controllers. It builds on their expertise, helps them investigate breaks, and suggests actions for them to review. The intended result is that controllers can spend more of their time on analysis, judgment, and strategic decisions.

One figure shows the volume involved. In the first month it was used, the Claude Sonnet 4.6 agent processed 18,000 breaks across multiple systems in order to investigate them and identify their causes.

**Key terms**

- *Break:* a difference between financial records that don't match.
- *Controller:* a member of Morgan Stanley's finance staff who traces information across systems at the monthly close to explain such differences.